For a week, Anneliese has seen Claude Code produce weaker database migrations than before. She has confirmed the model with `/model`, checked the reasoning level with `/effort`, looked at the context window with `/context`, and reviewed her `CLAUDE.md` file. Nothing explains the drop, and she has started pasting screenshots into a document to send someone.

The `/feedback` command in Claude Code is the better route. She runs it and describes what she expected versus what she got. Feedback submitted this way includes the conversation transcript, which is the fastest way for Anthropic to diagnose a real regression.

Sending to Anthropic requires authentication. On third-party providers such as Amazon Bedrock, or with no Anthropic credentials configured, `/feedback` saves a local archive that she can send to her Anthropic account representative instead.